A travel-booking app should ping the traveler when its agent stops to wait for an answer. The first handler looks for session details in the notification, finds only a type and identifiers, and crashes with a server error.

Claude Managed Agents webhooks (beta) send the event type and ID, not the full object. The handler parses the body, branches on `data.type`, and retrieves the resource by ID. In Python, with `client` as the `anthropic.Anthropic()` client, `event` as the result of `client.beta.webhooks.unwrap()`, and `notify_user` as the app's own function:

```python
if event.data.type == "session.status_idled":
    session = client.beta.sessions.retrieve(event.data.id)
    notify_user(session)
return "", 204
```

The status code matters. Any `2xx`, including this 204, acknowledges the event. A `3xx` disables the endpoint immediately, while other failures, such as the earlier server error, are retried.